**Does a per-thread stream need some special preview option, or is it the one I already use?**

It is the same one. In Claude Managed Agents (beta), every thread of a multiagent session has a stream that accepts the `event_deltas[]` parameter you know from the session-level stream. With the brackets URL-encoded, the request looks like this, where `sid` is the session ID and `tid` the thread ID:

```
GET /v1/sessions/{sid}/threads/{tid}/stream?event_deltas%5B%5D=agent.message
```

Three rules apply once you are connected. Expect deltas for plain assistant text only, since a subagent's reply to its coordinator is never previewed. Collect the deltas in an accumulator that belongs to this connection and no other. Leave the read loop when `session.thread_status_idle` arrives, and check that event's `stop_reason` as you would for the session-level idle.